A technical writer spends the end of each cycle assembling a summary of what shipped, then helps a manager gather background for the team meeting. Both chores are addressed by Graph, the developer productivity product from LaunchNotes that is built on Claude in Amazon Bedrock. According to Anthropic's LaunchNotes case study, Graph generates customized, up-to-date release notes and technical docs in seconds. The same case study says Graph provides shared context for team meetings without manual preparation. Graph works from GitHub, Jira, and Linear data combined with Claude's analysis. For the writer, the claims cover three outputs: tailored release notes, technical documentation, and common background for a meeting.